**`mount_as` in an Amazon Bedrock session response**

`mount_as` is a field of the `s3_mount` resource, the object that describes an S3 folder mounted into the sandbox of a Managed Agents session (beta) on Amazon Bedrock. It takes one of two values, `"read_write"` or `"read_only"`. The value is the mode used to mount the folder each time the sandbox starts, as set when the session was created. It does not report the mode the folder is in right now.